A product manager testing a lesson-planning assistant finds that the documents look fine but the exchange is clumsy. Teachers have to ask twice for student handouts, and the chat ends with no suggestion of what to do next.

The Model Scaffolding bucket, marked `M`, in the rubrics of Anthropic's k12-teacher-skills repository evaluates the model's conversational behavior, not the artifact content. Its criteria cover whether the model asks for missing information before generating, whether it proactively produces student-facing materials without re-prompting, and whether it offers meaningful follow-up options at the close of Turn 1.

The repository's suggested system prompt for an LLM judge, a language model that scores outputs, keeps the split explicit:

```
Judge criteria in the `M` (Model Scaffolding) bucket against the chat
response.
```

All other criteria are judged against the attached lesson documents.